**Q: Is a "plugin version" in Claude Enterprise just a label on the plugin, like a tag I can move around?**

It is a separate object, and it is fixed once created. In the Plugins API, which is available to Claude Enterprise organizations only, each upload produces a plugin version: an immutable snapshot of the plugin's files from that one upload. The snapshot cannot be altered later, so changed files go up as another version.

Three fields identify it in a response. `type` is `plugin_version`, `id` starts with `pluginver_`, and `plugin_id` points to the plugin it belongs to. An excerpt:

```json
{
  "type": "plugin_version",
  "id": "pluginver_01Jd5sK2nQ8wE4rT6yU1iO3p",
  "plugin_id": "plugin_01Hq3vX8kZcN2mB7pR4tY9wL"
}
```